**There's an `httpx-aiohttp` line in our requirements that someone added ages ago to get `DefaultAioHttpClient()` working. Does it still belong there now that we're upgrading `anthropic` to 1.x?**

If `DefaultAioHttpClient()` is its only purpose, delete the line. The `anthropic` Python SDK 1.x includes its own aiohttp transport, the layer that sends the SDK's HTTP requests through the `aiohttp` library. The separate `httpx-aiohttp` package is no longer what makes that client work.

The `anthropic[aiohttp]` extra keeps its name in 1.x, and it now installs only `aiohttp`. Before removing the pin, search the project for `httpx-aiohttp` and `httpx_aiohttp` to confirm that nothing else depends on the package, then regenerate your lockfile.